**New to Claude Code. My office network goes through a proxy. How do I tell it where the proxy is?**

Use two environment variables. `HTTP_PROXY` specifies the HTTP proxy server for Claude Code's network connections, and `HTTPS_PROXY` specifies the HTTPS proxy server. Set them before launching `claude`, replacing the example address with your own:

```bash
export HTTP_PROXY="http://proxy.example.com:8080"
export HTTPS_PROXY="http://proxy.example.com:8080"
claude
```

Variables exported in a shell last only for that terminal session. To keep them, add the lines to your shell profile, such as `~/.bashrc` or `~/.zshrc`. Another option is the `env` key in a `settings.json` file, which Claude Code reads directly however it was launched.